A pet-sitting marketplace reaches its database through a middleman process that shares connections one transaction at a time, and a former engineer hand-wrote the connection strings. The team wants to know whether either choice matters for next month's upgrade.

Both matter for self-hosted Claude Managed Agents 0.20.0. The middleman is PgBouncer in transaction mode, and the same warning covers Azure's built-in PgBouncer. With that setup, change how the servers connect before you upgrade. Otherwise, sessions can end permanently, which for this marketplace could mean sitter-matching sessions that never resume.

The hand-written strings carry a different risk: some forms stop the server from starting. Check each database connection string that you wrote ahead of the maintenance window, since the server is already unavailable while you switch releases.